When may a junior model overrule a senior one? An auction-site developer faces the question after a stronger reviewer warned of a race between simultaneous bids, and the Claude Haiku 4.5 agent dismissed it because its own single-bid test came back green.

The reviewer is the advisor in the advisor tool, a beta Messages API feature (type `advisor_20260301`), and Haiku is the executor. Anthropic's Haiku coding prompt, for predominantly coding or write workloads, names two grounds for adapting advice:

```text
Give the advice serious weight. If you follow a step and it fails empirically, or you have primary-source evidence that contradicts a specific claim (the file says X, the paper states Y), adapt. A passing self-test is not evidence the advice is wrong -- it's evidence your test doesn't check what the advice is checking.
```

The green test meets neither condition, since it never exercised concurrent bids. A file showing that bids are already locked would contradict the specific claim and justify adapting.